`TokenGenerator`, from AWS's Python token-generator library, creates a short-term API key (a time-limited token derived from AWS credentials) for Claude Platform on AWS. Its `get_token()` method returns the token. You pass that value as `api_key` to `AnthropicAWS`, the Python SDK's beta client for this platform, exactly as you would pass a key generated in the AWS Console.

```python
from token_generator_for_aws_external_anthropic import TokenGenerator
from anthropic import AnthropicAWS

token = TokenGenerator(region="us-west-2").get_token()

client = AnthropicAWS(api_key=token, aws_region="us-west-2")
```